**Q: Experienced bioinformatician here. What data can Claude Science agents reach, who handles the environments, and do I lose my state on a restart?**

After you install Anthropic's Claude Science, its agents can be pointed at any local folder, including ones holding FASTQ files, AnnData objects, and Seurat objects. Beyond the local disk, they connect natively to S3, GCS, GitHub, and institutional literature access.

For environments, Claude Science manages Conda and pip environments per specialist.

A restart does not wipe your work. Sessions, kernels, and artifacts all persist across reboots of the machine running Claude Science.